**Working backward from how a run ended**

The aftermath of a workflow failure in Claude Managed Agents (beta) hints at when the server noticed a problem with its unpublished limits or rules for agent-written workflow programs. No run at all fits a workflow that was over a limit at the start. An ending of `unknown_error` fits a limit crossed once the run was underway. An ending of `program_error` fits a rule violation, other than a limit, discovered after the start. Each of these cases comes with a `workflow_run.error` event.